Enterprise Frontier Safeguards (EFS) has no access-request step for an approved company on two platforms: Claude Models on Google Cloud (Anthropic managed) and Claude Platform on AWS. Such a company doesn't need to request access before it sets out to offer EFS to its customers. Setup is still required, however. It begins when an admin accepts the terms, and it continues with steps that the company's Anthropic account team provides.